The plugin-structure skill, in the plugin-dev plugin of Anthropic's claude-plugins-official repository, gives four checks for a Claude Code plugin component that is not loading. First, verify that the file is in the correct directory and has the correct extension. Second, check the YAML frontmatter syntax, which applies to commands, agents and skills. Third, make sure a skill has a file named `SKILL.md`, not `README.md` or any other name. Fourth, confirm that the plugin is enabled in Claude Code settings.